The read and create limits in Claude Managed Agents (beta) stand in a four-to-one ratio:

| Endpoint type | Requests per minute, per organization |
| --- | --- |
| Read (such as retrieve, list, stream) | 1,200 |
| Create (such as agents, sessions, environments) | 300 |

Multiplying the create figure by four gives the read figure. These numbers describe only the endpoint limits, and an organization's spend limits and usage-tier rate limits apply in addition.